The `/regulatory-legal:cold-start-interview` skill in Anthropic's claude-for-legal repository handles regulators other than US federal agencies through the user. For state AGs, California's CPPA, EU DPAs, sector-specific regulators and non-US regulators, Claude is told to ask for the user's preferred feed URL or to direct them to the agency's website for the current feed. The stated reason: "Feed URLs change; don't rely on a cached list." When a named regulator has no known free feed, Claude flags it, asks how the user tracks that regulator now, and records the manual-entry fallback.